**`BatchListPage` methods for page-level control in the Anthropic Java SDK**

`BatchListPage` and similar page objects in the Anthropic Java SDK expose three methods for manual pagination of Claude API lists. `items()` gives the current page's results, `hasNextPage()` tells whether another page exists, and `nextPage()` fetches it.

```java
BatchListPage page = client.messages().batches().list();
while (true) {
    for (MessageBatch batch : page.items()) {
        System.out.println(batch);
    }

    if (!page.hasNextPage()) {
        break;
    }

    page = page.nextPage();
}
```

The loop reassigns `page` on each pass and stops once no further page remains.